**Q: Agent Proxy goes down. What happens to my self-hosted Claude Code runners? I assumed they'd just fall back to Anthropic.**

Plan for failures instead. While the self-hosted Agent Proxy is down, a runner that registers through it can't start, and the API calls of such a runner fail. The length of the outage matters too. If the proxy stays down longer than the runner's lease, the runner can be removed and then exits, and that interrupts every session running on it. An interrupted session may resume on another runner, but when it does, it loses any work it hadn't pushed. So a short outage means failed starts and failed calls, while one that outlasts the lease can also cost you unpushed work.